**Q: Isn't `serve_to_desktop: true` how you get Claude apps gateway policy settings into Claude Desktop's Code tab?**

That is the legacy approach. In a Claude apps gateway policy, `serve_to_desktop: true` offers the policy's `cli` settings to the Code tab, but it does nothing when Claude Desktop connects through `bootstrapUrl`.

The recommended route is to move the Claude Code settings from the `cli` key to the `code` key, which can cover the Code tab once the policy has a `desktop` key and users' machines are set up. In the same edit that renames the blocks, delete every `serve_to_desktop` line. The `code` key requires Claude Code v2.1.296 or later on the gateway server, and web search turns off in Claude Desktop when `code` settings apply there.